**`git` wrappers and orchestrator metrics on the self-hosted runner**

A user's own `git` wrapper on Claude Code's self-hosted runner faces new requirements in version 2.1.348, a breaking change. For git reads without workspace trust, the wrapper must allow `--exec-path`, `rev-parse` and `config`, and it must pass on `PATH` and `GIT_*` variables. The same release added orchestrator metrics that show when every `spawn-runner` hook slot is busy, along with failures that could not be reported to Anthropic.